**`research_topic`: parallel research in Anthropic's multi-agent guide**

`research_topic` is an async Python function in Anthropic's article "Building multi-agent systems: When and how to use them," published January 23, 2026. It works in three steps. A lead agent breaks the query into facets, meaning independent aspects of the question, with `lead_agent.decompose_query`. One `research_subagent` is created per facet, and `asyncio.gather(*tasks)` runs them all concurrently. The lead agent then merges what came back with `lead_agent.synthesize`.

```python
async def research_topic(query: str) -> dict:
    # Lead agent breaks query into research facets
    facets = await lead_agent.decompose_query(query)

    # Spawn subagents to research each facet in parallel
    tasks = [
        research_subagent(facet) 
        for facet in facets
    ]
    results = await asyncio.gather(*tasks)

    # Lead agent synthesizes findings
    return await lead_agent.synthesize(results)
```